MCP client spans were added to Claude API tracing on December 15, 2026. They cover the requests and notifications that the API sends to your MCP servers, including `initialize`, `tools/list`, and `tools/call`, with one span for each. They appear both on the Messages API and in Managed Agents sessions. Your server receives a `traceparent` value, and that value references the MCP client span.